Preserved thinking, on the Claude models that have it, makes three kinds of edit risky in a conversation run by the SDK's beta tool runner: a change to the system prompt, to the tools, or to an earlier message. Any of them invalidates the thinking blocks that follow the edited point. The request sent next can come back with a 400 error. That can happen even when your requests never asked for thinking.